Managers at a software firm insist that an accountant's dismissal had nothing to do with the concern she raised earlier. A junior attorney has the interviews lined up and asks what else should be gathered beyond each side's word.

Two items in the whistleblower sources checklist address this. The checklist is one of the templates that Claude uses under the internal-investigation skill in the employment-legal plugin, from Anthropic's claude-for-legal repository:

```yaml
  - id: 6
    source: "Comparator data — treatment of similarly situated employees
             who did not engage in protected activity"
    status: open
    notes: ""
  - id: 8
    source: "Timing analysis — proximity of protected activity to adverse
             action"
    status: open
    notes: ""
```

Comparator data here means how the firm treated employees in similar positions who did not engage in protected activity. The timing analysis looks at how close the accountant's report was to the adverse action, her dismissal. Both items start as `open`.